A writer agent that knows its grading criteria aims better, so adding the rubric to its system prompt has value. The limit is self-assessment: such an agent declares success once it believes it has succeeded, without going back to fetch a cited URL again or catching the gap between the quote it remembers and the quote on the page. Getting those checks done takes a separate grader, which Claude Managed Agents supplies through its beta feature Outcomes.